Git worktrees, as illustrated in "The Claude Code guide for startups" (August 20, 2026), let one repository with one object store have several checkouts that can be worked in simultaneously. The illustration shows three checkouts, each on its own branch. Every linked worktree is an ordinary directory with its own checked-out branch, and all three share the single `.git` object store, which in the example sits inside `acme-web`.